**Keeping an Agent Skill correct as time passes**

A migration from one API to another tempts a Skill author to write a cutoff date into the instructions: before August 2025 use the old API, after August 2025 use the new one. In an Agent Skill on Claude Platform, which is a set of instructions Claude loads when relevant, that kind of wording is a bad choice because it is bound to go out of date. Authors should omit content that will stop being accurate. The guidance calls such content time-sensitive information and says to keep it out of the Skill.